**Q: What's the one habit that makes an eval of a Claude app easiest to debug? Right now I store only pass/fail per case.**

Save the full trajectory for each (case, rep) pair, where a rep is one repeated trial of a case. This is the highest-leverage habit for a debuggable eval. A trajectory holds every message, every tool call and its result, and every error. Alongside it, keep the grader's own inputs and outputs.

With pass/fail alone, a surprising score forces you to run the case again to learn anything. With the saved record, you can read what happened and trace the score to one of two causes without re-running: a fact about the model, or a bug in the eval. The grader's inputs and outputs let you inspect the scoring step the same way.